Looking up weather for a place anywhere in the world, or exploring historical weather data and climate normals, is possible in Claude through a plugin from the Claude marketplace. AccuWeather® is the plugin in question, and its listing states that search works for any location worldwide and that those historical records and normals can be explored.